Client View and Component View, the two integration options of the Zoom Meeting SDK for Web, differ in API style, according to the zoom-meeting-sdk-web skill in the partner-built Zoom plugin for Claude. Client View, the full-page option built around `ZoomMtg`, has a callback-based API. Component View, the embeddable option, has a Promise-based API, so its calls can be awaited, as in the skill's minimal implementation:

```ts
await client.join({
  signature,
  sdkKey,
  meetingNumber,
  userName,
  password,
});
```

Here `client` is the object returned by `ZoomMtgEmbedded.createClient()`.